A web hosting company wants to see which action Claude is about to take, and with what arguments, so that it can stop risky deployments. The developer's first attempt searches Claude's prose for words like "deploy".

Inference hooks, offered only to Claude Enterprise organizations, give the company's AI security server (the HTTPS service that returns allow or deny verdicts) structured data for this. A `tool_use` block holds `id`, which the matching tool result references; `tool_name`, the tool's name; and `input`, the arguments the model passed.

On a tool call frame, sent before the calls run in organizations with **Validate tool calls** on, the block also has `tool_info`, an object saying who runs or provides the tool. Other frames leave `tool_info` out, and it is never `null`, so Python code can test for presence:

```python
if block["type"] == "tool_use" and "tool_info" in block:
    print(block["tool_name"], block["input"], block["tool_info"]["type"])
```